**Getting Claude Code signed in again once Okta emails are aligned**

A Claude Code user who hit an email mismatch error because Okta's SCIM provisioning and single sign-on sent different addresses needs to authenticate again once the admin has corrected the mappings, then check that the email is the one on their provisioned seat. In a Console organization, the command is:

```
claude auth login --console --sso
```

Otherwise, as on an Enterprise plan, they run:

```
claude auth login --sso
```